Teams that run Claude Code through Microsoft Foundry, Google Vertex AI, Amazon Bedrock or an LLM gateway gained a capability in release 2.1.281, and so did anyone whose session has telemetry turned off. The changelog for that version lists all five of these setups together as places where one feature now also works. That feature is Claude Code's support for AGENTS.md files.